**I'm an org admin. Surely I can delete a role we never use?**

We listed our Claude Enterprise roles through the Claude API, and one we don't need shows this:

```json
"source": {
  "type": "built_in"
}
```

I thought administrators could remove anything in their own organization.

**Answer:** Not this role. A `source.type` of `"built_in"` on an RBAC Role means Anthropic provisions it, and the organization's administrators can neither change nor delete it. If you're cleaning up based on the output of List RBAC Roles (`GET /v1/organizations/rbac_roles`, a beta organization API endpoint for Claude Enterprise organizations only), leave the built-in roles off your list of candidates for edits or removal.